**I run our marketing intake channel. Can I set up Claude Tag once so I'm not prompting it for every request?**

Give the Slack channel a standing role, which is an instruction saved to channel memory so that it applies to everyone's threads there. Post this once:

```text
@Claude remember for this channel: when someone tags you on a request, answer it from the brand guidelines and the marketing process docs, name the doc you used, and route anything the docs don't cover to the right owner with a one-line summary.
```

That role tells Claude to answer tagged requests as they arrive, name the doc it used, and route uncovered requests to their owner. Answering from those docs relies on a knowledge and docs connection such as Google Drive, Notion or Confluence.